**I applied the storage Terraform my software provider sent me. Where do I find the button to test it?**

You don't press it; your provider does. When you hold an Enterprise Frontier Safeguards (EFS) bucket as the customer of a company that offers Claude, that company registers the bucket and presses "Test setup". Wherever the Terraform file mentions the Claude Console or sends you to Anthropic, turn to that company instead.

Your part has two steps. Before applying, give the company your AWS account's ID, the bucket's name and the AWS region. Afterwards, tell it that the apply is done so it can run the test.